"Memory" in the Claude chat "+" menu works in one direction only: it turns memory off for a new chat and can't turn memory on. For that reason it is absent whenever there is nothing to switch off. You won't see it if memory is already off for your account, if memory is off for your organization, or if your plan doesn't include memory. Incognito chats, which are temporary conversations not saved to memory or chat history, don't show it either.